**Porting notes: carrying an Agent Skills integration beyond the Claude API**

A team has a custom Agent Skill that encodes its invoice-coding conventions. A custom Skill is a package of domain expertise and organizational knowledge that the team wrote itself. The integration uses the Messages API on the Claude API with `claude-opus-5`, and the team wants to know what to examine before adding another platform.

**How the current integration is assembled.** The Skill was uploaded through the Skills API. Creating one in Claude Code and adding one in claude.ai settings are the other ways to get a custom Skill. Each Messages API request names the Skill in `container.skills` by giving its `type` and `skill_id`. Each request also includes the code execution tool, because Skills run in that tool's container. With the Skill available, `claude-opus-5` uses it automatically when a request is relevant, as it would a pre-built Skill.

**Candidate platforms.** Besides the Claude API, Agent Skills have stable availability on:

- Claude Platform on AWS
- Claude Models on Google Cloud (Anthropic managed)
- Microsoft Foundry, with two limits

**The Foundry limits.** First, Agent Skills work there only on deployments hosted on Anthropic. Second, the skill version download endpoint is not supported:

```
GET /v1/skills/{skill_id}/versions/{version}/content
```

**What the team found.** A nightly job calls that endpoint to archive the content of each Skill version. The job cannot be pointed at Foundry.

**Actions before a Foundry port**

1. Confirm that the target deployment is hosted on Anthropic.
2. Search the codebase for calls to the download endpoint.
3. Remove the archive job's call from the Foundry code path.